Tool definitions, tool-use blocks and tool-result blocks all come from a single namespace when a C# program uses tools with Claude on the non-beta `client.Messages.*` path. In the Anthropic C# SDK that namespace is `Anthropic.Models.Messages`, and the types are the `Tool*` classes, `ToolUseBlock` and `ToolResultBlockParam`. Once the program calls `client.Beta.Messages.*` instead, it turns to `Anthropic.Models.Beta.Messages`, where the tool types follow the pattern `BetaTool*`.

```csharp
// non-beta call: Tool*, ToolUseBlock, ToolResultBlockParam
using Anthropic.Models.Messages;
```

```csharp
// beta call: BetaTool*
using Anthropic.Models.Beta.Messages;
```